When a chess-coaching app asks its agent to review the opening guide that it just wrote, the review leans on the agent's earlier reasoning about why certain lines were skipped. The developer wants a reviewer that judges the guide itself.

Outcomes in Claude Managed Agents (beta) are built that way. An outcome describes the finished artifact and comes with a rubric, a markdown list of scoring criteria. Once the outcome is defined with a `user.define_outcome` event, the harness automatically provisions a grader. That grader does not share the main agent's context window. It works in a separate one, so the agent's implementation choices do not influence its judgment. The developer's task is to write criteria such as "Each opening lists at least two common replies." The grader's feedback is then handed to the agent for its next iteration.